**Making a Claude Tag morning rollup show what needs action**

*I want my scheduled Slack summary to tell me what needs doing, and I'm worried it will just rehash yesterday's chatter. Does the wording matter?*

It does. Include the phrase "waiting on someone" in the prompt you give Claude Tag. Those words make the rollup, the recurring summary Claude posts, bring out actions as well as recapping the previous day. Here is the phrase in a complete scheduling message:

```text
@Claude every weekday at 9am, post a summary of open threads in this channel and anything that looks like it's waiting on someone.
```

With this wording, each weekday's post covers the channel's open threads along with items that appear to be waiting on a person.